**Alt+Y in the terminal, and finding the Effort slider**

Programs running in the VS Code terminal on Windows stopped receiving Alt+Y with Claude Code 2.1.339, released December 7, 2026. That went along with extending the extension's focus-Claude shortcut to the terminal. A second extension change in the release gave a direct route to the Effort slider, which sits in the model picker. To bring the picker up, type `/effort` and leave out the level.